A QA engineer has a finished feature and a spec file, and she is deciding whether Claude Code should check the work in her main session or hand it off.

The mental test used at Anthropic for choosing a subagent, an agent with its own fresh context window that returns only a final report, is: "will I need this tool output again, or just the conclusion?" She needs only the verdict, so a subagent fits.

Claude Code calls subagents automatically, but she can ask for one explicitly. Anthropic's April 15, 2026 session management guide offers these prompts:

- "Spin up a subagent to verify the result of this work based on the following spec file"
- "Spin off a subagent to write the docs on this feature based on my git changes"

A third example has a subagent summarize how another codebase implemented its auth flow.